**The origins of AI Fluency for K-12 Educators**

AI Fluency for K-12 Educators is a Claude Academy course that two organizations produced together: Anthropic and Teach For America. The partnership drew on research with pK–12 educators, that is, educators working from pre-kindergarten through twelfth grade. That research examined three things about AI adoption: what educators actually need, what concerns they hold, and what they aspire to.

Teach For America's role in shaping the course was central, and it took three forms.

The first was content. Teach For America contributed real classroom examples to the course.

The second was pedagogical expertise, meaning expertise in teaching itself. The organization applied it so that the course material reflects the way educators actually teach and learn.

The third was testing. Teach For America piloted the course exercises directly with teachers, and the purpose of those pilots was to gather concrete feedback.

Educators therefore appear at two distinct points in the development of AI Fluency for K-12 Educators. They were the participants in the research on needs, concerns, and aspirations that the course draws on, and teachers were also the people who tried the exercises in pilots. A student of the course's history should keep these two apart: the research concerned educators' views on adopting AI, while the pilots run by Teach For America concerned the exercises themselves.